# How to set up a Claude project that leaves room in the context window

The context window is the amount of information Claude can process and remember at once in a single chat. Its size is fixed for your plan and you can't enlarge it, so the practical goal is to spend the space well. The available strategies are using projects, shortening project instructions, removing unused project files, turning thinking off, lowering the effort level and turning off tools you don't need. They help with usage limits as well as context space. The steps below cover the three that concern projects.

1. **Put large bodies of material in a project.** Projects use retrieval-augmented generation (RAG), meaning that only relevant content is loaded into the context window. This lets Claude work more efficiently with larger amounts of information.

2. **Trim the project instructions to essentials.** Claude performs best when project instructions carry three things: general context about the project, key guidelines, and the role Claude should play. For a newsletter project, that could be a sentence about the readership, a few style guidelines and the role of copy editor.

3. **Move task-specific requests into the chat.** An instruction like "shorten this week's lead story" applies to one task, so type it in the conversation. Keeping such requests out of the project instructions keeps them concise and leaves more context space available.

4. **Clean out files on a regular basis.** Go through the project and remove files you're no longer actively using, such as drafts of issues that you've finished with.